The skeptic round 1 audit in anthropics/code-migration-kit-with-claude-code, which reviewed the inventory rows for migrating toml 0.10.2 from Python to TypeScript, corrected 3 decoder rows whose line citations were off by one. One citation moved from line 35 to line 36, and two moved from line 148 to line 149. The audit also noted one recursive `load` call that had been mislabeled as a forward to `loads`.